Dispatchers at a plumbing company use an assistant built on the Claude API to assign jobs. Lately it pauses after checking the crew roster and asks them whether it should really notify the nearest plumber, as the roster output told it to. No dispatcher typed that direction, and the extra question slows them down.

When Claude asks the user to confirm instructions that came from a tool result, the likely cause is that the developer's own instructions are being delivered inside `tool_result` content, the block that carries a tool's output. Here the roster function appends "Notify the nearest plumber" to its data. Claude is trained to regard instructions in that position as potentially untrusted third-party content.

The roster tool should return just the roster. The developer then sends the notify instruction in a `user` turn after the `tool_result` block, or in a mid-conversation system message on models that support one.